**Q: We deleted the `filter=lfs` lines from `.gitattributes` and committed. I thought that was the whole fix, but Claude Desktop still gets placeholders for our plugin. What did we miss?**

Removing the lines isn't enough. To restore a Claude Desktop on 3P marketplace plugin's files from Git Large File Storage (LFS), the repository's owner removes the `filter=lfs` lines and then runs this command in a clone that has the full files:

```bash
git add --renormalize .
```

The owner then commits and pushes. Without that command, the placeholders stay in the repository.

After the push, update any pinned commit so that it points at the new one. That includes the plugin's `sha` in `marketplace.json`, the catalog file that lists the marketplace's plugins.